**Q: Upgrading our Claude MCP connector calls from the April 2025 beta. Do I need to rewrite the whole server definition?**

No. Leaving `mcp-client-2025-04-04` takes one deletion from each `mcp_servers` entry: drop `tool_configuration`. The `type`, `url`, `name` and `authorization_token` fields stay unchanged. Then add an MCPToolset, an object with `"type": "mcp_toolset"`, to the Messages API request's `tools` array:

```json
{
  "mcp_servers": [
    {
      "type": "url",
      "url": "https://mcp.example.com/sse",
      "name": "example-mcp",
      "authorization_token": "YOUR_TOKEN"
    }
  ],
  "tools": [
    { "type": "mcp_toolset", "mcp_server_name": "example-mcp" }
  ]
}
```

This bare toolset enables all of the server's tools, so carry any old restrictions over with `default_config` and `configs`. Change the beta header to `mcp-client-2025-11-20` as well, since the connector is still in beta.